**Q: How do I stop Claude Code from editing an artifact's file during a publish? I changed a setting mid-session and nothing happened.**

The behavior is called a one-step artifact update: a small change Claude makes to an artifact's file as part of a publish, rather than through an `Edit` or `Write` call. To disable it, set `CLAUDE_CODE_ARTIFACT_PUBLISH_EDITS` to `0`. One place to put it is the `env` block of `~/.claude/settings.json`:

```json
{
  "env": {
    "CLAUDE_CODE_ARTIFACT_PUBLISH_EDITS": "0"
  }
}
```

If that's the setting you changed, the missing step is a restart. A running session doesn't reread the variable, so quit Claude Code and launch it again for the value to take effect.